A Website Auditor subscription is required to audit your own site with the Website Auditor plugin from the Claude marketplace. The subscription costs $10/month. Eligible new customers get a 7-day free trial; a payment method is required to take the trial, but there is no charge until the trial ends.